**What should I persist in my database after creating an agent in Claude Managed Agents? Just the ID?**

Store the version number too. Both `agents.create()` and `agents.update()` return `version` in their response, and keeping it next to `agent_id` lets you pin sessions to that exact configuration later. In the Python SDK, with `agent` being the object one of those calls returned:

```python
session = client.beta.sessions.create(
    agent={"type": "agent", "id": agent.id, "version": agent.version},
    environment_id=environment_id,
)
```

For an existing agent whose version you didn't record, call `GET /v1/agents/{id}` and read `.version`. That value is the current latest version, which may be newer than the one you originally created if someone has updated the agent since.